# Code review: CA replacement script for an MCP tunnel on Helm

This script covers part of replacing the certificate authority (CA) that setup created for a Claude Enterprise MCP tunnel installed with Helm.

```bash
(
  printf 'Setup token: '; read -rs TOKEN; echo
  [ -n "$TOKEN" ] && printf %s "$TOKEN" |
    kubectl -n mcp-tunnel create secret generic tunnel-setup \
      --from-file=setup-token=/dev/stdin
)
# stored CA is deleted here
helm upgrade mcp-tunnel \
  oci://us-docker.pkg.dev/anthropic-public-registry/charts/tunnel:<chart-version>@<chart-digest> \
  -n mcp-tunnel \
  -f values.yaml || true
```

**Token handling: keep it, and add one line.** Reading silently with `read -rs TOKEN` and piping to `--from-file=setup-token=/dev/stdin` is correct. Put `kubectl -n mcp-tunnel delete secret tunnel-setup --ignore-not-found` above it so that the Secret is recreated.

**Hard-coded name.** An install with another name needs that name wherever `mcp-tunnel` appears.

**Version and digest.** Fill both from our records, and make no further edit before upgrading.

**`|| true`: blocking.** This lets the script continue past a setup failure, which then stays hidden. The proxy keeps serving its current certificate until expiry, and the daily renewal reports nothing until 30 days before that date. Correct the error and rerun setup first. End the command this way:

```bash
  -f values.yaml &&
  kubectl -n mcp-tunnel rollout status deployment/mcp-tunnel &&
  kubectl -n mcp-tunnel get pods -l app.kubernetes.io/component=gateway
```

**Retries.** If setup halts at the tunnel's limit of two certificates, rerunning the whole script is wrong. Make room, then pick up at **Run setup** with the recorded old fingerprint.

**Other tools.** With Argo CD, a manual sync takes the place of `helm upgrade`, and Helm instructions apply wherever Argo CD has none. A `kubectl apply` or Kustomize install must not use this script, because those installs follow the procedure for a supplied server certificate, using its Helm steps.